**Q: What does it look like when a Sentry org refuses the OAuth token used by the Sentry triage agent on Claude Managed Agents?**

The Sentry triage quickstart in anthropics/claude-quickstarts lists three symptoms of an organization rejecting the token, which is bound to the user who approved it. Any one of them can be the sign:

- `mcp_authentication_failed_error` on the session
- a 403 from Sentry inside the MCP tool results
- an `invalid` verdict from the `mcp-oauth-validate` probe

The third can appear during setup, because `oauth_setup.py` runs that probe right after saving the credential to the vault. Organizations with enforced SSO or similar identity policies are the ones that can reject such tokens.